**`CLAUDE_CODE_DISABLE_POWERSHELL_PARSER_OVERLAP`**

`CLAUDE_CODE_DISABLE_POWERSHELL_PARSER_OVERLAP` is a Claude Code environment variable introduced in version 2.1.333 on November 30, 2026. Set to `1`, it makes Claude Code stop a slow PowerShell parser before that parser's retry starts, which means the original parser and the retry never run together.

```
CLAUDE_CODE_DISABLE_POWERSHELL_PARSER_OVERLAP=1
```